**Q: We run two local Microsoft 365 entries in Claude Desktop, both with `tenantId` set to `organizations`. Can I add the label list once and be done? Is there a limit?**

Once isn't enough, and the tenant value has to change. A `sensitivityLabels` list, which names the Microsoft Purview labels to block, covers only its own entry in `managedMcpServers`, so add it to both local Microsoft 365 entries. An entry with a label list also needs its `tenantId` set to your tenant's GUID; `common`, `organizations`, and `consumers` aren't accepted. As for the limit, you can list up to 48 labels.